Priya runs a small pottery studio and keeps her class bookings in an online scheduling service. Every Monday she pastes the week's bookings into Claude by hand. The service hosts a remote MCP server, an internet-hosted server that gives AI apps access to tools and data through the Model Context Protocol. On her individual Pro plan, she can link it to Claude as a custom connector, and the steps are the same on Max.

She opens the connectors page and clicks "+ Add", then "Add custom connector". She enters the server URL exactly as the provider documents it, including any path, as in `https://example.com/mcp`, and clicks "Continue". Claude fills in a name, which she checks because it is the name shown in the connectors list. She then checks the sign-in method and clicks "Add".